A Claude Tag block entry, the Bundle rule that refuses matching requests, works best when it covers a whole host. Limiting it to some methods or paths has two drawbacks in Anthropic-hosted environments. The block is less dependable, because the service might offer the same action through another method or path. Some tools can also fail, since Agent Proxy decrypts requests to the rest of the host, as it does for an allow entry. These entries are managed through the Claude Tag API, in beta for Claude Enterprise organizations only.